CLI sign-in, Workload Identity Federation or a Developer API key will authenticate you when adding a vault and a `wag` credential in Claude Managed Agents, while an Admin API key won't. The permission has to exist in the workspace where the agents run. It comes from the `developer` organization role if that is the Default Workspace, and from the Workspace Developer role anywhere else. These access rules govern workload authorization grants (WAG), a Claude API beta available by request that lets agents call MCP servers as themselves.